**Q: We have a case where the other side stayed silent rather than lying outright. How does the claim-chart skill's fraud template handle that, and what are the elements?**

The fraud / intentional misrepresentation template in the claim-chart skill of Anthropic's claude-for-legal repository allows for an actionable omission. It notes that some jurisdictions distinguish affirmative misrepresentation from omission, which is actionable only with a duty to disclose. Based on Restatement (Second) of Torts § 525 and CACI 1900, the five baseline elements are misrepresentation of material fact (or actionable omission), knowledge of falsity (scienter), intent to induce reliance, justifiable or reasonable reliance, and damages proximately caused by the reliance. Fraud must be pleaded with particularity under Fed. R. Civ. P. 9(b) and most state equivalents. The jurisdiction's pattern instruction or statute controls over this baseline.